AWS, Google Cloud, and Microsoft Azure each offer cloud platform APIs for Claude. These APIs are integrated with the provider's billing and with its IAM (identity and access management). They suit organizations that have existing cloud commitments, specific compliance requirements, or a preference for consolidated cloud billing. Which features are available, and when, varies by platform, so a team should check its platform's page before depending on a particular Claude feature.